After looking through a few dozen Zoom Team Chat identifiers, a freelance integrator thinks she sees a pattern. She is building a help desk bot for a client and considers splitting each string into pieces to work out whether it belongs to a person or a bot.

The strings are JIDs, the identifiers for users and bots in Team Chat, and the partner-built Zoom plugin for Claude advises against this shortcut. Its team-chat skill, in the anthropics/knowledge-work-plugins repository, includes a JID formats quick guide that says: "Don’t parse structure unless Zoom explicitly documents the format you need." A pattern noticed in sample data does not meet that condition. The integrator should check whether Zoom explicitly documents the particular format she wants to rely on. If it does not, she leaves the JID unparsed and treats it as an opaque identifier.